A café owner rings her bookkeeper and asks who still owes her money, which suppliers are waiting to be paid, and how much is in the bank right now. The bookkeeper wants to answer while she is still on the phone.

With the Dext connector for Claude, he can ask for these details directly. Its ledger detail features cover invoices, aged payables and receivables, fixed assets, journals and wages journals, read from Dext (a bookkeeping automation platform) and the connected accounting software. Aged receivables answer her first question and aged payables her second. The third comes with a condition: live bank balances are available for clients connected to Xero. If the café is connected to Xero, he can ask for the live balance too; the marketplace listing offers that feature only for Xero-connected clients.